**A bulk cleanup cannot touch everyone on the list**

Suppose a script works through a list of Claude Enterprise accounts, removing some people and changing the role of others via the Admin API. Certain entries are off limits: the API will neither alter nor remove these members. What sets them apart is an administrative role, such as membership admin or owner, the kind that is granted in claude.ai organization settings.